The `admin` query in the TRES Finance GraphQL API returns more than `organizationSettings`. According to the tres-settings-management skill, part of the TRES Finance plugin for Claude Code, it also exposes three fields. `orgName` holds the organization's display name, `disabledPlatforms` is a quick list of platforms whose collection is fully disabled, and `auth0Connections` lists the available SSO login methods. A one-line query serves as the quick check for disabled platforms:

```graphql
query { admin { disabledPlatforms } }
```